**Q: Just need one more stat on a slide. Can Claude add it without wrecking the rest, and how do I know where the number came from?**

Yes. In Claude for PowerPoint, select the slide and describe the data point you want, for example: "Add a data point about how AI is reducing fraud losses for neobanks specifically." Claude adds the bullet to the selected slide and touches nothing else. The new content goes into the correct text box and follows the formatting that is already there. As for provenance, Claude tells you where it sourced the additional data.